**A recognized deletion in a `-c` script can still run unprompted in Claude Code**

Claude Code looks inside scripts handed to a POSIX shell with `-c` and can recognize an `rm` or `rmdir` there that targets a critical path, such as the filesystem root or your home directory. Recognition doesn't always produce a prompt. If the session isn't in plan mode, and, from v2.1.345, isn't in auto mode, some of these inline-script removals can be approved silently. The setting that can approve them is the sandbox's auto-allow mode.